**How the ALB checks the health of Claude apps gateway on ECS Fargate**

The load balancer in front of Claude apps gateway, which Claude Code sessions use to reach Claude models, needs a path to probe and a port to forward to. The gateway container listens on 8080 and is checked with `GET /readyz`. In the worked AWS example, both settings belong to the Application Load Balancer's target group, created with `--protocol HTTP --port 8080 --target-type ip` and `--health-check-path /readyz`. Set `$VPC_ID` to your VPC before running the command:

```bash
TG_ARN="$(aws elbv2 create-target-group --name claude-gateway \
  --protocol HTTP --port 8080 --vpc-id "$VPC_ID" --target-type ip \
  --health-check-path /readyz \
  --query 'TargetGroups[0].TargetGroupArn' --output text)"
```